**Inherit in the Claude Tag version setting**

**Inherit** is an option of **Claude Tag version**, the admin setting on the **Advanced** tab of a Slack workspace's or channel's page under **Claude's access > Channels**. It works only when the workspace, or the **Slack** page above it, is set to **New**, the value that stands for Claude Tag. The other version, Legacy, is the retired earlier Claude in Slack. The setting does not exist for a Team plan organization that has the single **Respond in channels** switch.